While working with Claude on a Python MCP (Model Context Protocol) server for her logistics startup, Priyanka reaches a question about the SDK that goes past the patterns she has been following. She wonders where the full documentation is supposed to come from.

The Python MCP Server Implementation Guide in Anthropic's mcp-builder skill names the place. The guide concentrates on Python-specific best practices and examples, and for complete documentation of the MCP Python SDK it tells Claude to use WebFetch to load this address:

`https://raw.githubusercontent.com/modelcontextprotocol/python-sdk/main/README.md`

That URL is the raw README on the `main` branch of the `modelcontextprotocol/python-sdk` repository. The official SDK is what provides FastMCP, the high-level framework the guide's examples are built on, so Priyanka can open the same address herself when she wants to read the complete documentation.